Weather closes the upper lifts while a guest is still chatting with a ski resort's concierge agent, which runs on the Claude API with prompt caching. The backend patches the closure into the system prompt, and the cached portion of the conversation is lost, because editing the system prompt mid-session invalidates the prompt cache.

On models that support mid-conversation system messages, leave the system prompt alone and append a system-role message carrying the new instruction to `messages[]`:

```
{"role": "system", ...}
```

No beta header is needed. The cached prefix, meaning the unchanged beginning of the request, stays intact. A supporting model also treats the appended message as an operator-authority instruction rather than as user text, which suits a notice that comes from the resort and not from the guest. Models without this support need the fallback, a `<system-reminder>` text block in the user turn.